**An allowlisted registry doesn't mean an installed toolchain**

Being able to reach a package registry from a Claude Code cloud session says nothing about whether the matching toolchain is on the VM. The default network allowlist governs which domains are reachable, while the pre-installed list determines what software is present. A .NET project shows the gap, as its SDK is absent from a new session. The fix is the cloud environment's setup script. Claude can also install packages mid-session, but those installs don't carry over to other sessions.